More leverage over a pipeline without more process is the aim that one Claude marketplace listing attributes to the operator it has in mind. The listing says its connector was built for that person, who can use it to talk in plain language to their own leads, funnel and capture setup. The connector carrying this description is Mojo — Pocket Capture.